Veterinary clinics use a chat assistant whose developer has three wishes on a sticky note: a second model should answer when the first declines, she wants to pick that model herself, and she refuses to edit forty call sites. Her app uses the TypeScript SDK, and the API can't retry for the model and platform she runs on.

Client-side fallback, a beta SDK middleware for the Messages API, matches this case. It fits when Claude is called through the SDK and the API can't do the retry for the model or platform in use. It also fits when a single setting should cover every request a client sends, because it is set once on the client. And it lets her choose the fallback models and keep each conversation on the one that answered. Where server-side fallback is available, that option is preferred, since it needs one request instead of two.